During prototyping, the developer of a meal-kit planner skipped signing altogether and produced tokens whose header reads `{"alg": "none"}`. These worked against local mocks, but Anthropic refuses to trade them for Claude API credentials.

Workload Identity Federation verifies the JWT's signature when it is exchanged at `POST /v1/oauth/token`, and only asymmetric RSA and ECDSA algorithms are accepted: ES256, ES384, ES512, RS256, RS384, RS512, PS256, PS384 and PS512. Anthropic rejects `none`, and switching to HMAC does not help, because `HS256`, `HS384` and `HS512` are rejected too.

The header must also carry a key ID, `kid`, that matches a key in the issuer's JSON Web Key Set (JWKS). A token without `kid` is refused. A workable header for the planner looks like this, provided the JWKS has a key with that ID:

```json
{ "alg": "ES256", "kid": "planner-key-1" }
```